Nine tools that begin with `create_` and four that begin with `delete_` appear in the Claude marketplace listing for Rampify, an SEO plugin. Four objects have both: `create_keyword_cluster` and `delete_keyword_cluster`, `create_product` and `delete_product`, `create_spec_criterion` and `delete_spec_criterion`, `create_spec_task` and `delete_spec_task`. The other creation tools are `create_campaign`, `create_content_spec`, `create_feature_spec`, `create_project` and `create_tracked_link`. Rampify also lists `crawl_site`, `derive_keyword_clusters`, `generate_description`, `generate_meta` and `generate_schema`.